The anthropics/claude-for-financial-advisors Code of Conduct, published in Anthropic's GitHub repository for the Claude for Financial Advisors plugin, names five kinds of unacceptable behavior. The first is harassment, intimidation, or discrimination in any form. The second covers trolling, insulting or derogatory comments, and personal or political attacks. Public or private harassment is third, and publishing others' private information without explicit permission is fourth. The last item is broader: any other conduct that could reasonably be considered inappropriate in a professional setting.